A ski resort's lift-status boards are fed by a small Go program. One line on the board should come from Claude after it checks conditions and totals the open runs, and nothing else from the exchange needs to be shown.

The Go SDK's beta tool runner executes the tools Claude requests and sends back results. Calling `runner.RunToCompletion(ctx)` returns the final message along with an error value to check. `NewToolRunner` takes the slice of tools first, then `BetaToolRunnerParams`, which wraps the message parameters in its `BetaMessageNewParams` field. The tools `getWeather` and `calculateSum` are defined beforehand:

```go
client := anthropic.NewClient()
ctx := context.Background()
runner := client.Beta.Messages.NewToolRunner(
	[]anthropic.BetaTool{getWeather, calculateSum},
	anthropic.BetaToolRunnerParams{
		BetaMessageNewParams: anthropic.BetaMessageNewParams{
			Model:     anthropic.ModelClaudeOpus5_6,
			MaxTokens: 1024,
			Messages: []anthropic.BetaMessageParam{
				anthropic.NewBetaUserMessage(anthropic.NewBetaTextBlock(
					"Weather in Vail, CO? And what's 31 + 18?",
				)),
			},
		},
	},
)

finalMessage, err := runner.RunToCompletion(ctx)
if err != nil {
	log.Fatal(err)
}
```